**Two engineers discuss permissions in the Claude API latency workflow**

**Priya:** I typed "our summarizer is slow, make it faster" without using `/claude-api latency-optimize`. Did that count?

**Tom:** Yes. The claude-api skill reads a plain-words latency request the same way as text written after that subcommand. Either one becomes the request for its workflow, which aims to cut the time per completed task.

**Priya:** Files changed and I was never asked.

**Tom:** A request for changes is itself the yes to edit. The edits are uncommitted, and each can be reverted separately because they're made singly or as separate patches. Had you asked a question, requested links, said "change nothing" or sent the bare subcommand, you'd have been offered a described diff.

**Priya:** Then why did it stop before timing anything against the API?

**Tom:** That run is billed, and spending needs its own yes. Name a budget and every run inside it is covered, though nothing beyond it is. Committing or switching branches also requires asking you.

**Priya:** It suggested `cost-optimize`, the sibling workflow for spend. Does my agreement approve everything there?

**Tom:** It only starts that workflow. Its sign-offs and billed runs still need their own approval.

**Priya:** And if I leave for the weekend?

**Tom:** With you away, the application's files stay as they were. Each change is made and timed in a copy of the project, in a temporary directory the session can already write to, rather than on a new branch. Everything comes back as patch files, including the timing code.